# Decision guide: which Download File request fits your platform

The beta Files API method Download File has example requests for four platforms: the Claude API, Claude Platform on AWS, Google Cloud (Anthropic managed) and Microsoft Foundry. All four URLs end in `/v1/files/{file_id}/content`, and all four requests send `anthropic-version: 2026-10-21`. The base URL and the way you authenticate are what change, so pick by where you access Claude.

**You call the Claude API directly.** Use `api.anthropic.com` and pass the API key as a bearer token:

```bash
curl https://api.anthropic.com/v1/files/$FILE_ID/content \
    -H 'anthropic-version: 2026-10-21' \
    -H "Authorization: Bearer $ANTHROPIC_API_KEY"
```

**You use Google Cloud (Anthropic managed).** The project and the workspace ID go into the URL path, and the bearer token is an access token printed by `gcloud`:

```bash
curl https://claude.googleapis.com/v1/projects/$ANTHROPIC_GOOGLE_CLOUD_PROJECT/locations/global/workspaces/$ANTHROPIC_GOOGLE_CLOUD_WORKSPACE_ID/invoke/v1/files/$FILE_ID/content \
    -H 'anthropic-version: 2026-10-21' \
    -H "Authorization: Bearer $(gcloud auth application-default print-access-token)"
```

**You use Microsoft Foundry.** The resource name forms the start of the hostname, and the key travels in an `api-key` header with no `Bearer` prefix:

```bash
curl https://$ANTHROPIC_FOUNDRY_RESOURCE.services.ai.azure.com/anthropic/v1/files/$FILE_ID/content \
    -H 'anthropic-version: 2026-10-21' \
    -H "api-key: $ANTHROPIC_FOUNDRY_API_KEY"
```

**You use Claude Platform on AWS.** The host is `aws-external-anthropic.$AWS_REGION.api.aws`. The request is signed with AWS SigV4 and adds the `x-amz-security-token` and `anthropic-workspace-id` headers.

In short, the Claude API and Google Cloud requests use `Authorization: Bearer`, Foundry uses `api-key`, and AWS uses request signing.